An engineering manager at a logistics firm has a rule of thumb: her team doesn't build its workflow around tools that are still in an early trial. Months ago she passed on Anthropic's automated bug-finding review for repositories because it was a research preview, and she wants to know whether that has changed.

It has. Anthropic announced that Code Review has left research preview and is generally available. The announcement covers two account types: Claude Team organizations and Claude Enterprise organizations. Anthropic says the generally available version runs reviews about 3x faster than the preview did. It also lets admins set a review level separately for each repository. If her company is on Team or Enterprise, Code Review is now available to it as a released product.